Someone who wants an award for a sports team, a school class or a medal ceremony, ready to print, has the kind of request that one component of a Claude marketplace plugin is described as handling. It covers certificates, awards and diplomas, whether just one is needed or one for each name on a list. The component is certificate-maker, part of the Certificate Maker plugin.